For the question "is it us or them", and for what customers have heard so far, Claude looks to a status page, which includes upstream vendor status. Flag flips near onset come from LaunchDarkly or a similar feature flag tool, which also offers the fastest-to-undo mitigation when a flip lines up. Team-specific first checks and mitigation steps, replacing generic ones, come from runbooks in Notion, Confluence or Google Drive. Jira or Linear give "Open items" a ticket that tracks them. All four are optional connections for the claude-tag-oncall Slack plugin.